**Why one Claude streaming format is more complex than the other**

A client that receives several content blocks of different types within one streamed Claude response is dealing with the more complex of two streaming formats. A reference answer in Anthropic's Claude Cookbook RAG (retrieval augmented generation) guide of July 2, 2024 names this as the main difference between them. Text Completions streaming is the simpler format. The one whose responses can hold multiple content blocks of varying types is streaming from the Messages API.